Max 20x, one of Anthropic's Claude subscription plans, received a new name on October 30, 2026. On that date the Claude changelog carried an entry titled "The Max 20x plan is now called Ultra." From then on, Ultra is the name for the plan that subscribers had known as Max 20x, and it is offered alongside the separate Max plan.